**Q: I assumed every type in the Anthropic C# SDK's beta namespace starts with `Beta`, but `BetaMessageCreateParams` isn't what the examples use. What's the rule?**

No single rule covers it. In version 13.1.0 of the Anthropic C# SDK, the `Beta` prefix is applied inconsistently within `Anthropic.Models.Beta.Messages`, the namespace used with `client.Beta.Messages.*`. These names have no prefix:

- `MessageCreateParams`
- `MessageCountTokensParams`
- `Speed`
- `Display`
- `Effort`
- helper unions (wrapper types holding one of several variants) such as `Tool` and `ContentBlock`

A beta request to the Claude API is therefore built with plain `new MessageCreateParams { ... }`, taken from the beta namespace. Message and block types, such as `BetaMessage` and `BetaUserMessageParam`, do carry the prefix.